The `self_hosted` environment type in Claude Managed Agents, set with `config.type: "self_hosted"`, moves tool execution into a container you control. Bash commands, file operations and code run there, so filesystem contents and the sandbox's network egress never leave your environment. Anthropic's orchestration layer still runs the agent loop, and the inputs and outputs of tool calls still flow to Anthropic's control plane so the model can see results. `web_search` and `web_fetch` are the exception to local execution, because they run on Anthropic's servers.

```python
config={"type": "self_hosted"}
```